A change-management consultant is advising a large company that wants to give an AI assistant to every office worker. Her client asks whether any enterprise of comparable size has gone beyond a pilot, and how many of its people actually took part.

Salesforce is one documented case. Anthropic's case study "Re-engineering how a global enterprise builds itself," originally published Oct 26 2026, reported that more than 60% of Salesforce's 83,000 employees used Claude. It also reported that Salesforce was making Claude Code and Claude Enterprise available to all of its developers and knowledge workers as its preferred AI assistant and productivity tools.

She should keep the two statements apart. The figure of more than 60% described use at the time of publication, while availability to all developers and knowledge workers was described as a rollout in progress.